Time spent with a workspace's encryption key switched off still counts toward retention on Claude Platform. If the key stays disabled for three days, those three days elapse on the retention periods as well, and the same is true when the key is revoked. The key meant here is the customer-managed key (CMEK), which you keep in your own key management service and which is offered through Enterprise Data Controls or Enterprise Frontier Safeguards, currently in beta.